# Runbook review: retiring Claude Tag from a finished project channel

A teammate drafted these steps for removing Claude Tag, Claude's Slack app, from one channel:

```text
1. In the project thread, say "stay quiet in this thread unless tagged"
2. On the channel's page, open the ⋯ menu and choose Remove this scope
3. A Claude Tag admin chooses Delete bundle on the project bundle's page
4. Treat the bundle's credentials as unusable right away
```

**Line 1** does less than intended. The phrase stops Claude from following one active thread, not from working in the channel. Replace it with `/remove @Claude`, which ends Claude's ability to read or post there.

**Line 2** depends on that fix. A scope is a channel, workspace, or organization with its own settings page. **Remove this scope**, where the menu lists it, deletes the channel's sessions, memory, routines, and published artifacts. It may not silence Claude: if the workspace's own setting is on, or the workspace has none and the **Slack** page's setting is on, Claude continues answering with access inherited from the workspace. Running `/remove @Claude` beforehand prevents that.

**Line 3** needs two checks. A bundle holds credentials, and deleting it revokes them everywhere the bundle applied, not in this channel alone. Memory, routines, and transcripts are kept. An Owner or a Claude Tag admin may delete a bundle, but if a channel rule names it, only an Owner can. Where it is a channel rule's only bundle, the rule's environment disappears with it.

**Line 4** is wrong. Sessions already running may hold a revoked credential for a short window until the change propagates.